The uploaded-file path in the growth-pulse skill of Anthropic's Small Business plugin is described as "A first-class mode, not a degraded one," because many small-business owners have no clean connector on the growth side. A CRM deal export gives funnel conversion. A monthly sales report gives channel and product performance. A campaign performance CSV from Ads Manager gives campaign return, and pasted reviews give sentiment. Claude is told to read the header row, map the columns and build the identical pulse, naming any needed column that is absent rather than quietly dropping the view.